**Q: Where do I put `cache_control` for the computer toolset? There's no tool dict to edit, I just pass my desktop object in `tools`.**

Use the `tool_configs` constructor option. In the Anthropic Python SDK, the computer toolset `computer_toolset_20260801` is a single `tools[]` entry that bundles desktop tools such as `screenshot` and `left_click`. Giving `tool_configs={"cache_control": {"type": "ephemeral"}}` to your subclass of the beta class `BetaAbstractComputerToolset20260801` sets `cache_control` on that entry:

```py
desktop = MyDesktop(  # your subclass, forwarding **options to super().__init__
    backend,
    confirm=confirm,  # your approval callback
    tool_configs={"cache_control": {"type": "ephemeral"}},
)
```

Don't mix it up with the similarly named `configs` option, which turns individual tools off, as in `configs={"zoom": {"enabled": False}}`.